The internal-investigation skill in the employment-legal plugin of Anthropic's claude-for-legal repository defines three kinds of audience summary, each tied to a purpose. The HR summary supports an HR decision on disciplinary action. The Leadership/Board summary supports a governance decision. The outside counsel briefing is written for handing the matter off for litigation or deeper review.